Marta, a data engineer, works on her laptop most days and connects to a shared build server over SSH for heavier jobs. The server is about to be rebuilt, and she wonders whether any of her Claude conversations are on it.

Her company runs Claude Desktop on third-party (3P), which keeps conversations, settings, and credentials on the user's device. SSH remote sessions add a second location: the remote host also stores the conversations of those sessions. For most credential kinds, the remote host also receives her inference credential, the credential used to reach the model's inference endpoint. Marta should therefore expect the build server to hold the conversations that she ran there and, depending on her credential kind, to have received that credential.

How data is handled at the inference endpoint itself is a separate question, and the answer depends on the provider.